**Anthropic notifies the customer whenever I unlink them, so I don't have to, correct?**

Not correct: you should tell them yourself every time. In Claude Platform OAuth Linked billing (beta), whether Anthropic emails depends on where you unlink:

- **From your back end**, through either `auth.claude.com` or the Claude API: Anthropic emails the members of the customer's organization who have the Admin or Billing role.
- **In the Claude Console:** Anthropic sends them no email.

Even the back-end routes don't relieve you of the job, because Anthropic gives no guarantee that an email is sent or that it's delivered. Make your own notice part of every unlink.